**C# can't find `installation_preference`**

*I copied the field name from a JSON response into my C# code for the Claude Enterprise Plugins API. A teammate on PHP hit the same wall. Was it renamed?*

It's the same field with a different spelling in those SDKs. Two names related to installation settings, which control who can use an organization-owned plugin, vary by language:

| Where | Preference value | Inherits marketplace default |
| --- | --- | --- |
| API field name | `installation_preference` | `organization_installation_preference_inherited` |
| Java, PHP | `installationPreference` | `organizationInstallationPreferenceInherited` |
| C#, Go | `InstallationPreference` | `OrganizationInstallationPreferenceInherited` |

You need `InstallationPreference` with a capital first letter, and your teammate needs `installationPreference` with a lowercase one. The preference itself is one of `required`, `auto_install`, `available` or `not_available`.